**Worst case, a mediocre Agent Skill just gets ignored, right? I don't see how adding one could make our agent worse.**

It can make the agent worse, and there are three ways it happens. An Agent Skill (a directory containing a `SKILL.md` file plus any bundled scripts or resources) can trigger incorrectly, activating on requests that it has nothing to do with. It can conflict with other Skills that are already active. Or it can hand Claude poor instructions. Any of these can degrade agent performance, so a weak Skill is a real liability. In an enterprise setting, the rule that follows is to require an evaluation of every Skill before any production deployment.